**Q: I've built lab tools for years. As I read the bio-research plugin's guidance, a niche tool can still be worth building as long as it's essential for some application. Right?**

Right. The Technology Development framework in the Optimization Function Selection skill, from Anthropic's bio-research plugin, scores a tool on how widely it will be used and how critical it is for the application. A high score on either axis is sufficient. The limit is its "Critical Rule": "A tool that won't be widely used AND isn't critical for an application probably isn't worth building."

Its key questions are how many labs would adopt the tool, for what fraction of experiments it is the enabling technology, what becomes possible that wasn't before, and how hard it is to implement.